Three workspace actions can start a log of Anthropic personnel viewing your data, given Enterprise Frontier Safeguards (EFS) or the Enterprise Data Controls beta. Two of them, enabling EFS and attaching a customer-managed key, work on Claude Platform, Claude Models on Google Cloud (Anthropic managed) and Claude Platform on AWS. The third is disabling Anthropic Human Review, the review of automated safety findings by an Anthropic team, and it is a listed trigger on the first two platforms only. Each action affects just that workspace, and the log it starts is Access Transparency.